**Q: Does inventory-planner do anything with my calendar?**

It does when Google Calendar is connected. The inventory-planner skill in Anthropic's small-business plugin then tells Claude to offer a recurring calendar block for the restock decision, meaning a regular slot in which you decide what to reorder. The block is an offer, and it depends on that connection being in place. The skill's stated view is that restocking "works far better as a rhythm than as a fire drill." The instruction appears in the same step as drafting purchase orders and vendor emails for the owner's approval.